**A safety check that returned no answer**

Priya, a platform engineer, set up Claude Code so that a check runs through her team's review tool while Claude works. One afternoon the check produced neither a pass nor a fail, and Claude Code displayed this:

```
MCP tool "<tool>" on server "<server>" needs a person's approval, which a hook's call can't ask for
```

Her check is a hook that calls a tool on an MCP server, with the real tool and server names filling the two placeholders. That tool requires a human to approve it, and a call made by a hook has no way to request the approval. As a result, the hook gave no verdict, so Priya should not read the silence as a pass. Claude Code puts the remedy in the message itself, and she should read the full text and apply the fix it gives.